**`agent.chat()` on a LlamaIndex ReAct agent (Python)**

`agent.chat()` sends a plain-language question to a LlamaIndex `ReActAgent`, an agent that alternates reasoning with tool calls. The Claude Cookbook ReAct agent tutorial, published March 2, 2024, uses it on an agent backed by Claude Opus 5.5 and built over QueryEngine tools. These are RAG (retrieval-augmented generation) tools that answer from indexed documents. Below, `query_engine_tools` is the list holding the tools for Lyft's and Uber's 2021 10-K filings.

```python
from llama_index.core.agent import ReActAgent
from llama_index.llms.anthropic import Anthropic

llm = Anthropic(model="claude-opus-5-5")
agent = ReActAgent.from_tools(query_engine_tools, llm=llm, verbose=True)
response = agent.chat("What was Lyft's revenue growth in 2021?")
```